**Q: I run on-call for a small team. My understanding is that Claude Agent SDK incident examples only observe and summarize, and never fix anything. True?**

Not for "The site reliability agent", a February 2026 recipe in the Claude Cookbook (platform.claude.com/cookbook) by Ben Lehrburger and Isabella He. It builds an incident response agent on the Claude Agent SDK and equips it with read-write MCP tools, so the agent can make changes as well as inspect. The recipe covers three stages of an incident: autonomous diagnosis, remediation, and post-mortem documentation. Remediation is the fixing step you thought was missing, and the post-mortem stage handles the write-up afterward.